A screenwriter's assistant holds a whole series bible in a cached prompt and runs sessions long enough to need summarizing. The developer assumes that a backup model reuses the cache and also rescues any summary that gets declined.

Neither assumption holds for server-side fallback, the beta Claude API feature driven by the `fallbacks` field and the header `server-side-fallback-2026-07-01`. Prompt caches belong to a single model. When a refused request moves to a fallback model, that model doesn't read the cache that the first model built, series bible included.

Compaction and context editing do carry over to the fallback model, so long sessions keep those settings. The exception is the summary itself: a declined summary doesn't fall back to another model, and the assistant has to handle that outcome in its own code.